Declan's getting-started guide for workshop attendees has two steps for a Claude Code plugin: register the catalog it comes from, then install it. Attendees keep skipping the first step and asking why the second doesn't work.

In Claude Code v2.1.292 or later, the `--marketplace <source>` flag of `claude plugin install` merges both steps. It installs the plugin from the marketplace at `<source>`, and it adds that marketplace first if the person hasn't added it yet.

```bash
claude plugin install formatter --marketplace <source>
```

Declan replaces `<source>` with the source of his marketplace. With this flag the plugin is given by its bare name, `formatter`, with no `@marketplace` suffix. His guide should state the version requirement, and attendees can run `claude plugin install --help` to see which options their version supports.